**Does uninstalling the Claude app from Slack delete our data?**

Usually, with one Enterprise Grid exception. When you uninstall the Claude Tag app from a Slack workspace, Anthropic deletes the same Claude data it deletes when you disconnect the workspace: sessions and transcripts, memory, routines and artifacts, scopes, and members' account links. It also deletes the app's installation credential.

On Slack Enterprise Grid, this holds when the app was installed on an individual workspace and you uninstall it there. If the Grid is connected to Claude and an org-wide installation also includes that workspace, Claude keeps working in the workspace and the data might not be deleted. On Grid, account links also stay while another workspace in the Grid, or the Grid itself, is still connected to your organization.